A machine learning engineer, Wei Ling, alternates between trivial renames and thorny debugging in a single Claude Code session. She has been opening the `/effort` slider each time the work changes and would like a quicker way to nudge the setting up or down.

Two actions in Claude Code's `Chat` context, the main chat input area, step through effort levels:

- `chat:increaseEffort` moves to the next higher effort level. Its default keys are Shift+Up, Ctrl+X = and Ctrl+X Ctrl+=.
- `chat:decreaseEffort` moves to the next lower effort level. Its default keys are Shift+Down, Ctrl+X -, Ctrl+X Ctrl+- and Ctrl+X Ctrl+_.

The change is for the current session. These shortcuts have requirements of their own, which are worth checking if a key doesn't respond. Wei Ling presses Shift+Up before a hard bug and Shift+Down for the routine edits afterward.